**Manifest keys that replace their default location in Claude Code plugins**

`commands`, `agents`, `outputStyles`, `workflows`, `experimental.themes` and `experimental.monitors` are the replacing keys in a Claude Code plugin manifest. Setting one of them in `plugin.json` takes the place of that component's default location. With `commands` set, for example, Claude Code doesn't scan the default `commands/` directory. Listing the default explicitly keeps it and adds more alongside:

```json
{ "commands": ["./commands/", "./extras/"] }
```